Wanjiru triages bug reports for a mobile banking app's front-end team. She spends her day in GitHub issues and wants to know which of her ordinary actions there will bring Claude into a thread.

Her repository runs Claude Code Action (anthropics/claude-code-action) with no explicit `prompt` input, which is the condition for Interactive Mode, also named tag mode. Under that condition three things activate it:

- an `@claude` mention in a comment
- assigning an issue to the claude user
- applying a label

So she can type `@claude` in a comment, hand the issue to the claude user, or label it. If someone later adds a `prompt` to the workflow step, the action runs in agent mode, its automation mode, instead. These triggers are described in the project's experimental features page, whose note says such features are unstable, not supported for production, and may change or be removed.